**Incomplete content blocks in the Claude beta Messages API**

The beta version of Anthropic's Messages API defines `BetaIncompleteContentBlock` as a union, meaning that a value of this type takes exactly one of several shapes. There are five shapes: `BetaIncompleteTextBlock`, `BetaIncompleteThinkingBlock`, `BetaIncompleteToolUseBlock`, `BetaIncompleteServerToolUseBlock` and `BetaIncompleteMCPToolUseBlock`.

The two simplest members hold strings. A `BetaIncompleteTextBlock` is labeled `type: "incomplete_text"` and contains `text` along with `citations`, which is either an array of `BetaTextCitation` objects or null. A `BetaIncompleteThinkingBlock` is labeled `type: "incomplete_thinking"` and contains one string, `thinking`.

More detail comes with `BetaIncompleteToolUseBlock`, whose label is `type: "incomplete_tool_use"`. It has a `name` string, a `tool_use_id` string and a `toolset_name` that is a string or null. An optional `caller` field records which party invoked the tool call, which is either the model directly or a server tool acting on the model's behalf. The input so far is held in `partial_json`. That string can be empty, and it can be invalid JSON.

In the following illustration, whose values are placeholders, `partial_json` stops partway through an object and would not parse:

```json
{
  "type": "incomplete_tool_use",
  "name": "close_tab",
  "partial_json": "{\"tab_id\":",
  "tool_use_id": "example_id",
  "toolset_name": "browser"
}
```

The optional `caller` field is left out of this example. Code that parses `partial_json` has to allow for an empty string and for a fragment like the one shown.